An events coordinator runs a weekly Zoom meeting for volunteers and wants attendees to join it through a branded page on the charity's website. He asks his developer whether the Video SDK is the right tool.

The video-sdk/web skill in the Zoom plugin (from Anthropic's knowledge-work-plugins repository) draws a clear line here. It states that it is for "custom video sessions, not embedded Zoom meetings." The coordinator's weekly call is a real Zoom meeting, so it falls outside that scope.

For a user who wants a custom interface on top of a real Zoom meeting, the skill tells Claude to route to a different skill: the Meeting SDK web component-view skill at `meeting-sdk/web/component-view/SKILL.md`. The video-sdk/web skill would apply if the charity were building its own video sessions in the browser.